To report monthly Claude adoption per department, Dmitri has been adding each day's active headcount, and his engineering group now shows more people than it employs. List User Activity, available on Claude Enterprise with an API key scoped to `read:analytics`, can aggregate rows per RBAC group and compute the figure for him:

```
GET /v1/organizations/analytics/users?starting_date=2026-09-01&ending_date=2026-10-01&group_by[]=rbac_group_id
```

Each grouped row carries `distinct_user_count`, the number of distinct active users it represents. In this date-range mode the value is recomputed as an exact distinct count of the group's active members across the whole window; it is never a sum of per-day values. The field is set only for grouped rollups, so without `group_by[]` the per-user rows return it as null.